**Q: I'm new to Claude and curious what other people tend to do well. Which good habits show up most often?**

Anthropic's AI Fluency Index (February 2026) ranked 11 behaviors by how often they appeared in 9,830 Claude.ai conversations. Iterating and refining led by a wide margin. The six most common were:

- Iterating and refining: 85.7%
- Clarifying the goal before asking for help: 51.1%
- Providing examples of what good looks like: 41.1%
- Specifying the format and structure needed: 30%
- Setting the interaction mode: 30%
- Communicating tone and style preferences: 22.7%

One conversation could show several behaviors, so the percentages add up to more than 100.